**Honestly puzzled: the search result only shows `"tool_name": "get_weather"`, yet Claude called the tool with correct arguments. How did it know the schema?**

The Claude API supplied it. A tool search returns `tool_reference` blocks, small pointers such as:

```json
{ "type": "tool_reference", "tool_name": "get_weather" }
```

Before Claude sees one, the API automatically expands it into the full tool definition, schema included. The response shows you the pointer, while Claude works from the expanded version.

You write no code for this step and never expand references yourself. Your one responsibility is to provide all matching tool definitions in the `tools` parameter, since that is where the API gets the definition. In practice, every deferred tool (one marked `defer_loading: true`) is sent in full on each request.